**Why one session mixes tags and pixels**

During a single task, `claude-sonnet-5-5` might click a menu link by its tag on one page and then click by pixel position on another. This mix is expected, because pages differ in how much structure they make available. A developer can tilt the balance through the wording of the prompt and through what the application's browser automation sends back. In Claude's browser use tool (`browser_toolset_20260801`), the two styles are known as element references, which come from `read_page` or `find`, and coordinates, which are measured in viewport pixels.